`deletion_protection` on `anthropic_beta_claude_tag_slack_channel`, a resource of the Anthropic Terraform provider, defaults to `true` and makes Terraform refuse to destroy or replace the channel. Destroying the resource removes the Slack channel from Claude Tag, with the sessions and memory it had before. Before a destroy or replacement, apply `deletion_protection = false`, and apply `enabled = false` too if Claude is on in the channel:

```terraform
deletion_protection = false
settings = {
  enabled = false
}
```